Luis writes a monthly briefing for a trade association of coffee importers. He needs articles to cite, numbers to quote and well-formed queries to find both, and a colleague asked him for the exact tool names involved so that she can put them in the team's how-to notes.

He points her to the Meltwater MCP server, which connects AI tools and workflows to Meltwater's media and social intelligence. On its Claude marketplace listing, three of the ten tools share the prefix `unified_retrieval_`:

```
unified_retrieval_document_retrieval_tool
unified_retrieval_query_gen_tool
unified_retrieval_statistics_retrieval_tool
```

All three also end in `_tool`, and only the middle part differs: `document_retrieval`, `query_gen` and `statistics_retrieval`. Luis asks his colleague to copy the names exactly and to note beside them that the Meltwater server requires an active Meltwater subscription.